**Where to look up a failed Zoom REST API call**

A developer whose Zoom REST API request fails needs to connect the HTTP status and Zoom's numeric error code to a cause and a fix. The Zoom plugin for Claude, which plans, builds and debugs Zoom integrations, keeps that mapping in one reference. The plugin is partner-built and lives in Anthropic's knowledge-work-plugins repository on GitHub. Inside its `rest-api` skill, the troubleshooting folder holds the file that pairs statuses and error codes with solutions, named `common-errors.md`.